"Claude on Google Cloud: Monitoring and Securing Agents at Scale" is a technical webinar presented jointly by Anthropic and Google Cloud and available on demand. Its subject is running Claude agents in production. The session works through three activities: building the agents with the Claude Agent SDK, applying guardrails at every tool call an agent makes, and sending traces and audit events into Google Cloud Observability. The featured speakers are Roy Arsan of Applied AI at Anthropic and Ivan Nardini, Developer Relations Engineer (AI/ML) at Google Cloud.